**Worked example: asking an already linked customer for a refresh token**

A team linked Example Customer Inc. through Linked billing (Claude Platform OAuth, beta) with the scope `billing:attribution`. Later the team decides that it needs a refresh token, a choice that depends on how its back end bills.

**Step 1: change the app.** The wider scope needs **Offline access** turned on for the app, so the team enables it first.

**Step 2: change the scope.** The edit goes in the pushed authorization request, the back end's POST to `https://auth.claude.com/v1/oauth/par` that carries the approval's details. This excerpt shows three fields of the JSON body:

```json
{
  "scope": "billing:attribution offline_access",
  "connection_type": "organization_shared",
  "connection_auth_target": "platform"
}
```

Only `scope` differs from before. The other two fields keep their values, because `connection_type: "organization_shared"` and `connection_auth_target: "platform"` are what mark the request as Linked billing.

**Step 3: send the customer to approve again.** The `request_uri` from the first link can't be reused, since each one works once and expires after 10 minutes. When the customer clicks the link button, the back end sends a new pushed authorization request. It then redirects the browser to `https://auth.claude.com/oauth/authorize` with its `client_id` and the new `request_uri` in the query string.

**Step 4: store the new connection.** Adding `offline_access` for a customer who is already linked makes a new connection that replaces the earlier one. After the callback checks on `state` and `iss`, the back end exchanges the code and stores the connection ID and OAuth tokens that come back.